A developer at a contract manufacturer wants to read how a plugin works before recommending it. She has the files open and is looking for where each skill starts and where the approval rules are kept.

Anthropic's Claude for Manufacturing plugin is laid out in three parts:

- `skills/` holds the seventeen skills, twelve atomic and five chains. Each `SKILL.md` is the entry point, and detail is in that skill's `reference/` folder.
- `shared/` holds the rules every skill links: approval gates, computed figures, replies and saved pages, and live dashboards. It also holds the contracts in `shared/contracts/` and the plant setup script in `shared/scripts/`.
- `.claude-plugin/` and `.mcp.json` hold the plugin manifest and the one declared connector, Fusion.

She opens a skill's `SKILL.md` first, then goes to `shared/` for the approval gates.